Whether Claude checks with a person before changing something in QuickBooks depends on that person's choices, because the user decides when Claude asks first. Under certain settings, changes are made with no request beforehand. Anthropic's Claude changelog describes this arrangement for Intuit QuickBooks in Claude, the plugin that categorizes transactions, reconciles accounts and manages bills.